Outbound web identity federation is an AWS account-level flag that must be on before a workload can use STS tokens for Workload Identity Federation (WIF) with the Claude API. It is off by default. To switch it on in the AWS console, open **IAM**, select **Account settings**, and enable **Outbound web identity federation**. A Python call through `boto3`, run from a shell, does the same:

```bash
python3 -c "import boto3; boto3.client('iam').enable_outbound_web_identity_federation()"
```